**The MCP server's log and uncaught exceptions**

The MCP server's log is where the MCP Python SDK (version 2) writes any exception that a tool's own code doesn't catch. An exception is an ordinary Python error, such as one raised by a library during an API call. Claude gets no explanation for such a failure, only a line like `Error executing tool find_available_rooms`, but the exception is recorded for the developer. Reading the log lets the developer track down what caused the tool to fail.